"Roots walkthrough" is a lesson in the Claude Academy course "Model Context Protocol: Advanced Topics", a course on the Model Context Protocol (MCP). It is numbered lesson 6 of 11, and its listed length is 15 minutes. The lesson before it is "Roots", and the one after it is "JSON message types".